**I used the Connect workload wizard in the Claude Console for my Azure VM's managed identity and left everything as it came. Those defaults should work, right? I still get a 401.**

One default doesn't fit managed identities. Azure issues managed identity tokens with as much as 24 hours between `iat` (issued at) and `exp` (expiry). The federation issuer's `max_jwt_lifetime_seconds` setting caps the token lifetime Anthropic accepts in a Workload Identity Federation exchange. The wizard's Microsoft Entra tile sets it to `7500`, and the general default is 1 hour, so either value rejects a 24-hour token with `401` `Authentication failed`.

Raise it to `86400`. The wizard has no field for this during creation, so edit the issuer afterward on the **Issuers** tab of the Workload identity page, or update it through the Admin API:

```json
"max_jwt_lifetime_seconds": 86400
```